**README: running the haiku-of-the-day script**

This repository holds one script that asks Claude for a haiku through the Anthropic Python SDK and prints it.

*Prerequisites*

You need Python 3.10 or newer, which is the oldest version the SDK supports. Install the base package:

```bash
pip install anthropic
```

*Configuration*

The script passes no key in code. When `api_key` is omitted, the `Anthropic` constructor falls back to `os.environ.get("ANTHROPIC_API_KEY")`, so the environment variable is all it needs. To keep your key out of commits, we recommend python-dotenv with a `.env` file containing this line:

```
ANTHROPIC_API_KEY="my-anthropic-api-key"
```

Check what kind of key you were given. With a personal or service account key scoped to the organization, requests should name a workspace by sending its ID in the `anthropic-workspace-id` header. The Python SDK offers a per-request option for choosing the workspace.

*The script*

```python
from anthropic import Anthropic

client = Anthropic()

message = client.messages.create(
    model="claude-opus-5-6",
    max_tokens=1024,
    messages=[{"role": "user", "content": "Write a haiku about autumn rain."}],
)

for block in message.content:
    if block.type == "text":
        print(block.text)
```

*Notes for contributors*

`Anthropic` is the synchronous client, so the `create` call returns the finished message before the loop starts. The three arguments are the model name, a cap on output tokens and the conversation as a list of role-and-content dictionaries.

Please keep the `if` inside the loop. A reply comes back as a series of content blocks in `message.content`, each with a `type`, and the script reads `block.text` only after confirming that the block's type is `"text"`. Patches that treat `message.content` as a plain string will be sent back.